A machine is ready for the Java path of the Claude API quickstart when it has JDK 25 or newer and at least one of Gradle and Maven on the `PATH`. With those in place, the developer sets up a project for the Anthropic Java SDK that consists of a build file and a folder for `QuickStart.java`. That folder is `src/main/java`, created inside `claude-quickstart`.

```bash
mkdir -p claude-quickstart/src/main/java
```